Repeating a plugin archive download in the Claude Enterprise Plugins API gains nothing, since a version's files are fixed once uploaded, and it uses up part of the limit on read requests. A job that keeps local copies should therefore download every version only once. To discover versions it does not yet hold, the job lists the plugin's versions (`GET /v1/organizations/plugins/{plugin_id}/versions`) whenever it sees an unfamiliar value in the plugin's `served_version_id` or `latest_version_id`.